# CloudFormation and Terraform side by side for EFS storage

Enterprise Frontier Safeguards (EFS, in beta) can keep a Claude Platform workspace's Sealed Safety Data in an Amazon S3 bucket that you own. The **Connect storage** dialog in the Claude Console supplies a setup file that creates the bucket, its KMS key and the IAM roles, for either CloudFormation or Terraform. The two runs start alike and differ in the details.

| | CloudFormation | Terraform |
| --- | --- | --- |
| Where the file goes | An empty folder | An empty folder, because Terraform loads every `.tf` file it finds there |
| First command | `aws sts get-caller-identity` | `aws sts get-caller-identity` |
| What you run next | The dialog's deploy command, as shown, in the same terminal | The dialog's commands, from that folder |
| What must not change | The stack name `anthropic-storage-<RoleDigest>` | The file |
| Sign of success | `Successfully created/updated stack` and the stack's name | `Apply complete!` and a list of outputs |

In both cases the identity check has to show the bucket's AWS account, and the commands arrive with your values filled in. `RoleDigest` is a 20-character value already present in the deploy command, and the template rejects a stack with any other name. Terraform's outputs include the bucket's name, its region and the key's ARN.

Terraform carries extra duties. It must be version 1.5 or later, with AWS provider version 5 or 6. Every apply, first or later, calls for reading the plan before typing `yes`, and a first plan that destroys anything means you stop.

The Terraform file also has no backend block, so state stays in the folder. Keep all of it, including `terraform.tfstate`, `.terraform/` and `.terraform.lock.hcl`. If the state is lost, the next apply fails at the bucket until you restore the state or run `terraform import` for the resources.